**Retrying failed MCP servers together in Claude Code**

When several MCP (Model Context Protocol) servers have failed to connect or need authentication, a Claude Code user in the interactive terminal can retry the whole group with one command. This became available in version 2.1.284, and it reaches every server in either of those two states at the same time. The command that does it is:

```
/mcp reconnect all
```